**Relabeling the tasting-notes guide**

A craft brewery now sells cider too, so a developer wants the agent's "Beer notes" guide to read "Drink notes". It looks like a cosmetic edit, but the guide has a year of revisions behind it.

The guide is an `anthropic_skill` in the Anthropic Terraform provider, and two edits replace that resource: changing `display_name`, and changing the `name` in `SKILL.md`. Replacing a skill deletes all of its versions.

The `deletion_protection` argument defaults to `true`, and while it's on, a plan that includes such a change fails. If losing the versions is acceptable, turn protection off before making either edit:

```hcl
deletion_protection = false
```

Apply that first, because the provider reads the setting from state, and rename in a later apply. A new `name` in `SKILL.md` also has to match the top-level folder in every `path`.